**Client-side managed settings and the first marketplace registration**

Client-side managed settings, deployed to the developer's machine, cover a moment that a Claude apps gateway policy can miss. Claude Code's first registration of `claude-plugins-official` can run before the developer signs in to the gateway, when no gateway policy has arrived. The setting that blocks it, such as a `blockedMarketplaces` entry naming the marketplace or `CLAUDE_CODE_DISABLE_OFFICIAL_MARKETPLACE_AUTOINSTALL` set to `"1"`, should therefore be delivered in client-side managed settings as well as in the gateway policy's `cli` or `code` block.